"Log my calls to Salesforce" is the kind of request that calls for getting call content into a CRM, the system where a sales team records its leads and deals. Notes and transcripts are pulled through Zapier from Dialpad, Aircall, Fireflies.ai, Fathom or Plaud, and summaries are saved as CRM notes or tasks. In the Zapier for Sales plugin for Claude, the component responsible is call-logging.